**Q: Moved a connected folder to an external drive. Will Claude Desktop follow it?**

No. Even on macOS 14 or later, Claude Desktop doesn't offer to keep a renamed or moved folder connected in these storage situations:

- The folder moved to another drive or volume.
- The folder moved to the Trash.
- The folder's drive is disconnected.
- The folder is on a network drive.
- The folder is on a drive that isn't in a Mac format.

When any of these applies, no prompt appears and Claude can't reach the folder. To work with it again, connect it to the session from its new location.